**When a new role calls for a different tone**

A consultant was promoted to account lead and now writes to executives. Her drafted replies still sound like her old, chatty messages, and she fixes each one by hand.

She should update the style guide in Claude for Outlook, the add-in for Pro, Max, Team, and Enterprise plans. The style guide is what Claude wrote from her sent mail so that drafts match her voice. There are three ways to update it:

1. Select "Learn my writing style" again under Writing style in Settings.
2. Edit the guide in Settings.
3. Tell Claude in chat how drafts should sound. Claude shows the change in a card and saves it only if she allows it.

Claude also suggests such changes while "Let Claude suggest improvements" is on under Instructions in Settings.